**Need a copy-paste entry for the wait tool with a one-hour limit.**

Put this in the `tools` of your Claude API request:

```json
{ "type": "wait_20261101", "name": "wait", "max_wait_seconds": 3600 }
```

The wait tool gives Claude a way to wait for the result of an async tool call. Leave `type` and `name` exactly as shown, because they're always `wait_20261101` and `wait`. The `max_wait_seconds` field is optional and sets the longest that one wait can last. It takes a whole number of seconds between `1` and `86400`. You can also add `cache_control`, which is optional here as on any tool.

The API tells Claude the value of `max_wait_seconds` without enforcing it, so your application has to apply the one-hour limit. A custom tool named `wait` can't sit in `tools` beside this entry.